**Q: Building a commit-message Agent Skill. What should the examples look like, and do I still need a written rule?**

You can use both: several input/output pairs, then a single line naming the style. One pair and the closing rule look like this:

````markdown
**Example 1:**
Input: Added user authentication with JWT tokens
Output:
```
feat(auth): implement JWT-based authentication

Add login endpoint and token validation middleware
```

Follow this style: type(scope): brief description, then detailed explanation.
````

Add further pairs ahead of the rule. A bug fix for dates shown incorrectly in reports could map to `fix(reports): correct date formatting in timezone conversion`, and a maintenance change to `chore: update dependencies and refactor error handling`. The pairs show Claude the style and amount of detail, and the final line states the format in words.